**Q: Bain and Anthropic partnership: what kinds of client work does it cover?**

Three areas were named. When Bain & Company and Anthropic announced their global partnership on August 25, 2026, they said they would work together on client engagements spanning AI strategy, technology modernization, and AI-enabled operations. Those engagements serve the partnership's stated goal of helping enterprises move from AI experiments to deployments that produce measurable business results. Bain took on this work as a Global Premier partner, the top tier of the Claude Partner Network.